**Q: Endpoint for org-level rate limits on the Claude Platform?**

That is List Organization Rate Limits in the Claude Platform Organization API:

```
GET /v1/organizations/rate_limits
```

It lists the Messages API rate limits for your organization, and the path needs no workspace ID or other identifier. Keep it apart from List Workspace Rate Limits, `GET /v1/organizations/workspaces/{workspace_id}/rate_limits`, which lists the rate limits of a single workspace. When the question is what Messages API limits apply to the organization, call `GET /v1/organizations/rate_limits`.